Claude Haiku 5.5 is the exception to how the Claude API prices long-context requests. On this model, a prompt costs more once it exceeds 100,000 tokens. On other Claude models, long-context requests are billed at standard pricing. Price is one of two things worth checking before sending a long request to the Claude API, and request size is the other.